An effort sweep on the Claude API runs the same sample requests at each `output_config.effort` level, on one model that exposes the parameter, and compares accuracy and cost. It is the only way to learn whether more effort still buys accuracy on a given workload. Difficulty alone doesn't settle the question: on one deep-research benchmark, the published scores were nearly level across `low`, `medium` and `high` while cost per task climbed. Hard work therefore does not automatically need high effort.